# How a Rust MCP client connects to a server with rmcp

The Model Context Protocol (MCP) lets a client application discover and call the tools that a server offers. In Rust, the rmcp crate supplies the session machinery. The example chatbot client for the `2026-07-28` revision of MCP wraps it in an `MCPClient` struct with a `connect_to_server` method, which runs in four stages.

The first stage launches the server. The client takes the command and arguments supplied on its own command line and starts the server as a child process. A `ClientConfig` gives the client its identity, `mcp-client-rust`. Without that config, the client would report rmcp's own crate name and version.

Negotiation comes second. `serve_with_lifecycle` in `ClientLifecycleMode::Auto` probes `server/discover` for `2026-07-28` and falls back to the `2025-11-25` `initialize` handshake.

```rust
let mut command = Command::new(&server_args[0]);
command.args(&server_args[1..]);
let process = TokioChildProcess::new(command)?;

let config = ClientConfig::new(
    ClientCapabilities::default(),
    Implementation::new("mcp-client-rust", "1.0.0"),
);
let session = config
    .serve_with_lifecycle(
        process,
        ClientLifecycleMode::Auto {
            preferred_versions: vec![ProtocolVersion::V_2026_07_28],
            legacy_version: Some(ProtocolVersion::V_2025_11_25),
        },
    )
    .await?;
```

Discovery is third. `session.list_all_tools().await` returns every tool that the server advertises, and `tool.name` holds each tool's name. The client prints those names next to the negotiated protocol version, which it reads from `session.peer_info()`, substituting `"unknown"` when no peer info exists.

```rust
let rmcp_tools = session
    .list_all_tools()
    .await
    .context("Unable to list tools from server")?;
let tool_names: Vec<String> = rmcp_tools
    .iter()
    .map(|tool| tool.name.to_string())
    .collect();
```

The last stage saves state for later queries. The client's helper `convert_tools(&rmcp_tools)` turns the MCP tool list into the form used in model requests. That result goes into `self.tools`, and the live session goes into `self.session`.